**Q: I'm terrible at formulas, and one cell is showing an error. Do I have to go back to the chat each time?**

Not if you can edit the sheet. In Claude Sheets (beta), type = in a cell, describe what you want in plain words, and select "Write this formula." When the result appears, select "Keep" or "Discard." For something simple, like "=sum B2 to B5," the formula may show up right away for you to select.

For the broken cell, select it and choose "Fix with Claude," then "Keep" or "Discard" once you see the fix. If the option reads "Ask Claude to fix" instead, it opens the chat. Work Claude does this way counts toward usage limits.